**Which conversations follow a member to their Claude account**

Chats created through the connection a member ends up using can be reassigned to the member's Claude account. The transfer happens at the first add-in load after the member connects, or later for chats tied to a Microsoft account, which need Office to confirm that account. Chats from a different connection stay on disk unlisted. All Outlook conversations in the same storage are lost to the initial sign-out that the member steps request. These rules apply when a Claude for M365 third-party platform deployment moves to the Enterprise Admin Console.